A procurement officer needs a customer reference on how often a model makes things up before he signs off on an AI vendor. Anthropic's case study on Armanino LLP contains a direct statement from AJ Yawn, Partner in Charge, Product & Innovation. Yawn said Armanino evaluated every foundation model available on Amazon Bedrock and found Claude "the consistent top-performer." In his view Claude hallucinates a lot less, meaning it produces fewer fabricated statements, and its output quality is significantly better than any other model the firm evaluated. He summed it up as "It's simply night and day." The officer should file this as Yawn's assessment from Armanino's own testing.